Claude Fable 5.1 at `high`, its default effort, averaged 80.0 on the Chartography chart-reading benchmark when Anthropic ran it alone three times on October 7, 2026. The individual scores were 82, 79 and 79, obtained with the same implementation and platform settings as the Claude Opus 5.5 Chartography runs. Its earlier solo runs, from August 24, 2026, carry two caveats. Six attempts hit the 15-minute session cap and were scored 0, and in each run Claude Opus 5 answered two charts after a safety refusal.